Two volunteers maintain a community library's catalog app, which has started to crawl. One suspects the search routine. The other thinks the trouble could be anywhere and wants everything checked.

Both have a route in Anthropic's October 6, 2025 article "Optimize code performance quickly." It says bottlenecks can be identified by pasting suspicious functions into Claude.ai for immediate analysis, or by using Claude Code to scan an entire codebase for performance issues.

The first volunteer copies the search function into Claude.ai, a free web interface that needs no setup, and asks how to make it faster. The second, who has no single suspect, installs Claude Code, the agentic terminal tool, with `npm install -g @anthropic-ai/claude-code`, runs `claude` in the project, and asks about ways to optimize the code.